**My keep-alive job for the Claude prompt cache blindly replays whatever request went out last. It fails right after we compact a long conversation. Is that expected?**

If you use compaction on demand, yes. A keep-alive request is a replay with `max_tokens` set to 0, sent to refresh the 5-minute cache. The Claude API rejects a `max_tokens: 0` request that carries the top-level `compaction` parameter, so a compaction request from compaction on demand can't be re-sent for this purpose.

Add a check to the job: before replaying the saved body, look for a top-level `compaction` field, and don't send that request as a keep-alive when the field is present.